**Q: I've got my PDF base64-encoded already. What's the exact structure the Claude API expects me to wrap it in?**

Wrap it in a document content block. In Python, with `file_bytes` as the base64-encoded string of the file:

```python
{
    "type": "document",
    "source": {
        "type": "base64",
        "media_type": "application/pdf",
        "data": file_bytes,
    },
}
```

The outer `"type"` of `"document"` marks the block as a document rather than an image. Everything about the file sits in the nested `"source"` object: its `"type"` of `"base64"` says how the data is encoded, `"media_type"` identifies the file as a PDF, and `"data"` carries the encoded string. This block then goes into a user message's list of content blocks, next to a text block with your instruction for Claude.